On the Claude API, Anthropic's SDK tool runner works with two APIs: the Messages API and Managed Agents. Claude Platform on AWS has the same coverage. The tool runner is the SDK helper that runs a developer's tools in response to Claude's tool calls. Each of the four pairings of platform and API is in beta, and each covers all models. For Managed Agents, the support takes the form of a session tool runner in the Python, TypeScript and Go SDKs, while the session runs the agent loop.